Local MCP servers from plugins, the organization's marketplaces included, could stop running in third-party (3P) deployments after Claude Desktop v3.1623.0 (2026-10-20). So could local servers in Claude Code's `managed-mcp.json` that use `${VAR}` and, in Code, those from Claude Code's own configuration files. Remote and org-plugins directory servers were unaffected. Since v3.1623.4 (2026-10-22), a `managed-mcp.json` server with `${VAR}` only in `env` values is allowed to run. The cause of these stops is `isLocalDevMcpEnabled` being `false`.